**An AKS cluster on Calico wants `closed` egress**

Restricting sandbox egress with `closed` or `gateway` mode isn't available to a self-hosted Claude Managed Agents install on an AKS cluster that runs Calico or Azure's engine; it should stay on `egress.mode: publicInternet`. Those two modes depend on three things: the `cilium` engine, LocalDNS turned off, and additional setup found in the documentation shipped inside the release archive. The chart learns which engine the cluster uses (`cilium`, `calico` or `azure`) from `aks.networkPolicy`.